The Splice MCP Server is the server behind Splice's listing on the Claude marketplace. According to that listing, it gives music creators access to tools for discovery and for ideation. Those tools draw on Splice's catalog of royalty-free samples, which the listing describes as extensive.